The Tier 4 rule against removing earlier content has one exception. Under preserved thinking, the Claude API check on Claude Fable 5.1, Sonnet 5.5+ and similar models that earlier history is unchanged, Tier 4 covers prefix surgery done to save cost: snipping, pruning old tool results, and removing content after a cache breakpoint. No workaround exists for these, so a harness should stop doing them. The exception applies when the conversation holds a secret, personal data or injected text. That content should be removed, even though removal is otherwise discouraged.